MultiVI is a deep generative model for analyzing multiome data, which means RNA-seq and ATAC-seq measured simultaneously from the same cells. Anthropic's bio-research plugin, kept in the knowledge-work-plugins GitHub repository, documents it in a reference file of the scvi-tools skill, `bio-research/skills/scvi-tools/references/multiome_multivi.md`. That file is titled "Multiome Analysis with MultiVI" and covers joint RNA and ATAC-seq analysis from multiome experiments.